**If I ask for 50 MB per tool result on the Compliance API local session messages endpoint, do I get it or an error?**

Neither. A value above the server maximum, about 1 MiB for each string, is clamped to that maximum. On this Claude Enterprise endpoint, `tool_result_max_bytes` caps tool results and `tool_use_input_max_bytes` caps tool call inputs, and each defaults to 10,000 bytes. Pass `-1` to request the maximum directly. Avoid `0`, which is rejected with 400 Bad Request.

```bash
curl --fail-with-body -sS -G \
  "https://api.anthropic.com/v1/compliance/apps/sessions/local/clls_01HxKpLmNoPqRsTuVwXyZaBc/messages" \
  -H "x-api-key: $ANTHROPIC_COMPLIANCE_ACCESS_KEY" \
  -H "anthropic-version: 2026-10-21" \
  --data-urlencode "tool_result_max_bytes=-1" \
  --data-urlencode "tool_use_input_max_bytes=-1"
```

The Compliance Access Key needs the `read:compliance_user_data` scope.